**Q: We already push server-managed settings to everyone, so I figured the easiest spot for a blocking hook for Claude Desktop SSH sessions is there. One place, done. Any reason not to?**

There is a good one: server-managed settings also apply on computers that lack the hook's scripts, so don't define a hook copied from a plugin there.

Put it on the remote machine itself, in either the managed settings file or Claude Code's mobile device management (MDM) policy. Before you add it, confirm that Claude Code applies the source you chose. By default, Claude Code selects one managed source by rank and ignores most keys in lower-ranked sources, which matters because you deliver server-managed settings. Also make sure that everyone the hook applies to can read the file.